**Q: If my plugin fails the directory's security scan, will I be told why?**

You'll see the category of the finding when the scan recorded one. Each scan by Anthropic's directory validates the plugin against the directory's rules and runs a security scan. When a version fails the security scan, the developer portal at claude.ai/directory/manage shows the finding's category, for example **Sends data to an undisclosed destination**. The category appears only if the scan recorded one, so a failed security scan may not come with one. A failed security scan on a plugin that has never been published also rejects the submission, which you then fix and send back with **Resubmit for review** on the **Review** tab.